**Design note: upgrading a service from Claude Agent SDK for TypeScript 0.1.54 to 0.2.6**

*Context.* The service was built on version 0.1.54 of the Claude Agent SDK for TypeScript. It uses the experimental v2 session APIs that this version introduced for simpler multi-turn conversations (`unstable_v2_createSession`, `unstable_v2_resumeSession` and `unstable_v2_prompt`), and it connects to MCP (Model Context Protocol) servers. Four releases along the way affect the plan.

*Required code change.* Release 0.1.72 changed the name of the V2 session method `receive()` to `stream()`, to be consistent with Anthropic SDK patterns. Every call to `receive()` on a V2 session will be rewritten as `stream()`.

*Dependency choice.* The zod library became a peer dependency of the SDK in release 0.1.10, with the range `^3.24.1`. Release 0.1.71 added `^4.0.0` as an option in addition to that range. Because the older range was kept, the service can stay on zod 3 for this upgrade and treat a move to zod 4 as separate work.

*Better connection diagnostics.* Release 0.2.0, dated 2026-01-07, gave `McpServerStatus` an `error` field for failed MCP server connections. The service's status page will display that field for any server whose connection failed.

*Compatibility check.* Release 0.2.6 put a `claudeCodeVersion` field in the SDK's `package.json`. Its purpose is to let a program determine which Claude Code CLI version is compatible. The build script will read this field and print it in the build log, so the team no longer has to track the matching CLI version by hand. This field is the reason that 0.2.6 is the target: it is the first release that carries it.